**Q: If Haiku, Sonnet and Opus all ace the same eval, how far apart are they on cost in practice?**

One measured example comes from Claude Academy's Introduction to Evals course. Its August 2026 demo ran a 50-case report-extraction eval for Meridian, a fictional consultancy, and all three models scored 100% with the improved prompt. Cost per completed task is the price of one pass through all cases divided by the correct answers.

| Model | Run cost | Cost per completed task |
|---|---|---|
| Claude Haiku 4.5 | $0.0468 | $0.0009 |
| Claude Sonnet 5 | $0.1250 | $0.0025 |
| Claude Opus 5 | $0.3040 | $0.0061 |

Haiku 4.5 was the lowest. These figures reflect August 2026 standard prices, and results will differ on newer models.